**Briefing: what the Zoom REST API skill bundles and what it links to**

*Subject.* `build-zoom-rest-api-app` is a reference skill at `skills/rest-api/SKILL.md` in the Zoom plugin, a partner-built plugin in Anthropic's `anthropics/knowledge-work-plugins` repository. It offers two kinds of material: its own guides, and links to code that Zoom publishes.

*Bundled guides.* The library is divided into core concepts, complete examples, troubleshooting and references. References is the biggest of the four. The skill describes it as 39 files covering all Zoom API domains, arranged under the headings Core APIs, Communication, Infrastructure, Advanced and Additional API Domains.

*Linked code.* The skill names eight official repositories, all by Zoom and all under github.com/zoom. Five concern OAuth, and three of those five concern S2S (Server-to-Server) OAuth:

- `oauth-sample-app` is the OAuth sample.
- `server-to-server-oauth-starter-api` is the S2S OAuth starter.
- `user-level-oauth-starter` is the User OAuth repository.
- `server-to-server-oauth-token` is the S2S token repository.
- `server-to-server-python-sample` is the Python S2S sample.

The other three are `rivet-javascript`, which is the Rivet library, `websocket-js-sample`, which is the WebSocket sample, and `webhook-sample-node.js`, which is the webhook sample.

*A related warning.* The skill states that the Marketplace "JWT" app type for REST API access is deprecated and tells developers to migrate to Server-to-Server OAuth. It adds that the deprecation does not affect the JWT token signatures used in Video SDK.